**Q: If one of our organizations switches off its Security posture page, surely my parent organization's key can still read its results?**

It can't. Once the Security posture page in claude.ai Organization settings has been turned off for an organization, the Compliance API's Security posture results endpoint returns 404 for that organization. A key belonging to the parent organization receives the same 404.

The 404 continues until the page is turned on again. If you report across organizations, check whether the page is off when one of them starts returning 404. Other causes produce that status too: a plan other than Claude Enterprise, a Claude Console organization, and, for some organizations, a 404 even when every condition is met and the page is on.